"How teams at Anthropic use Claude Cowork" is an Anthropic guide that profiles four of the company's internal teams. It treats each one as an archetype of knowledge work: finance is data-heavy, legal is document-heavy, sales is relationship-heavy, and product is cross-functional. According to the guide, all four followed the same pattern, which was to start with a specific pain point, build a plugin, and iterate. The guide also offers a second reading, in which each team climbed the same five levels of Claude Cowork adoption, only against different work.